`provider "anthropic"` with `platform = "bedrock"` is the block that directs the Anthropic Terraform provider (beta) at Claude Managed Agents on Amazon Bedrock. Two more arguments go with it, and `organization_id` stays out.

```hcl
variable "aws_region" {
  type = string
}

variable "aws_account_id" {
  type = string
}

provider "anthropic" {
  platform       = "bedrock"
  aws_region     = var.aws_region
  aws_account_id = var.aws_account_id
}
```

Such a configuration is limited to the provider's Amazon Bedrock types. Each agent names its model with an inference profile ID, for instance `us.anthropic.claude-sonnet-5-5`.